A food-delivery company is rewriting its menu-tagging service from PHP to Go, still on Azure and still reaching the Claude API through a managed identity. The developer searches the Go SDK for `identityProvider` and finds that the Microsoft Entra token is handed over under another name.

Each Anthropic SDK has its own name for the Workload Identity Federation option that supplies the identity token:

| Language | Option |
| --- | --- |
| Python | `identity_token_provider` |
| TypeScript | `identityTokenProvider` |
| PHP | `identityProvider` |
| C# | `IdentityTokenProvider` |
| Go | `option.WithFederationTokenProvider()` |
| Java | `IdentityTokenConfig` |
| Rust | `.identity_token()` |

For the rewrite, the Go option is `option.WithFederationTokenProvider()`. Once it is supplied, the SDK exchanges the Entra token at `POST /v1/oauth/token` and handles refreshes. Where the option takes a token provider, the SDK calls it again at every refresh.